Your analysts use Claude to explore data, your engineers get coding help from it, and your staff work with an assistant. When these activities are for you or your team, they all fall under the same answer to a question that Anthropic's Verification Portal can ask as you link an AWS account or a Google Cloud project. The question is what the account is used for, and the matching answer is **Internal use**.